Mei, an operations coordinator, uses Claude Desktop, which her organization has set up with its own model provider. She allowed her ticketing tools last week. Yet when Claude started a plan on its own, she was asked to approve those same tools again.

Her ticketing tools are connector tools, and the relevant feature is auto mode, which runs a check on Claude's actions. Claude Code 2.1.359, released on January 5, 2027, improved auto mode in Claude Desktop with an organization's own provider or server: in a plan that Claude starts, connector tools that the user already allowed run after auto mode's check, without a prompt.

The conditions all matter for Mei. She must be in auto mode, Claude must have started the plan, and she must have allowed the tool already. Auto mode's check still comes first; only the prompt is gone.